**My agent runs without permission prompts, but I still want one MCP server's tools reviewed. Can I single out that server?**

Yes. In the TypeScript Agent SDK (`@anthropic-ai/claude-agent-sdk`), the `Query` object returned by `query()` has a method for this case: `setMcpPermissionModeOverride(serverName, mode)`. It gives one MCP server's tools a stricter permission mode than the session's. Use it when the session's mode skips per-action prompts but calls to one server should still be reviewed.

```typescript
import { query } from "@anthropic-ai/claude-agent-sdk";

const q = query({ prompt: messageStream });
await q.setMcpPermissionModeOverride("deploy-tools", "default");
```

Two conditions apply. You need TypeScript SDK v0.3.187 or later, and the method is only available in streaming input mode, the same constraint that `setModel()` and `setPermissionMode()` have.